**Keeping web fetch while blocking sandbox commands**

An admin of Claude Desktop on third-party (3P) may want Claude to fetch web pages in Chat but never execute commands in the advanced file analysis sandbox, which shares the `allowedEgressHosts` list with web fetch. That combination is available, at a cost: Claude's shell tool stops running commands in Code sessions and tasks too, home-screen tasks among them. The configuration that produces it is adding `"Bash"` to `disabledBuiltinTools`.